# Market sizing in Claude Cowork

Market sizing estimates how large a commercial opportunity is. A common framework for it is TAM/SAM/SOM, which narrows the estimate from the total addressable market to the serviceable addressable market and then to the serviceable obtainable market. Producing such an estimate takes research, calculation and presentation, and Claude Cowork can carry out all three stages as one end-to-end task.

Cowork is a workspace in Claude. It comes with the Claude Desktop app, and remote sessions bring it to web and mobile as well. Anyone who intends to use remote sessions should first check whether their plan includes them.

The division of labor is simple. The user describes the market to be sized and states which outputs are wanted. Claude takes care of the methodology and saves the finished files to the user's computer. Prior material is optional: Claude can build on research or company data that the user supplies, and it can also begin with nothing but the market question.

For a request that asks for a presentation, a workbook and a source document, Claude researches the market, applies TAM/SAM/SOM and returns three coordinated files:

| File | Format | Contents |
|---|---|---|
| Presentation | PowerPoint (.pptx) | The results of the analysis |
| Workbook | Excel (.xlsx) | All calculations, with methodology |
| Source document | Markdown (.md) | Citations for all data points |

Each file answers a different question. The deck states what was found, the workbook shows how the figures were calculated, and the Markdown document records where the underlying data came from.